**Q: Where do my results get saved after a law-student plugin session? I haven't made a study plan yet.**

Without a study plan, the `session` skill in the claude-for-legal law-student plugin writes your results at the end of the session to this file:

```
~/.claude/plugins/config/claude-for-legal/law-student/session-history.yaml
```

The destination changes if `study-plan.yaml` exists. In that case the skill appends the results to `session_history` inside `study-plan.yaml`, following the schema defined in the plugin's `study-plan` skill. Results are recorded either way, and the presence of `study-plan.yaml` decides which file receives them.